Mariam leads accounting at a mid-sized distributor, and her auditors ask hard questions about any automation that touches the books. She wants to know whether anything built on Claude is aimed at finance work specifically.

The Claude Marketplace lists BlackLine Systems in that role. The listing categorizes it as an agentic finance and accounting platform and marks it as powered by Claude. Its tagline reads: "Audit-ready AI for every finance and accounting process, from close to cash."

The tagline speaks to two of Mariam's concerns. "Audit-ready" is BlackLine's claim about how its AI fits with audit scrutiny, and "from close to cash" states the range of processes it claims to cover. To look further, she can open the BlackLine Systems page on the Claude Marketplace, which sets out what the platform can do and how to buy it.